A trivia-night host bot on Claude Haiku 5.5 wants two things at once: no reasoning, for snappy replies, and tolerance for corrected scores in earlier messages. The request combining both comes back as a 400.

The tolerance setting is `drop_block`, a mode in which thinking blocks (stored reasoning) that follow an edited part of the history are dropped instead of failing the request. It depends on `block_binding`, and on Claude Haiku 5.5 `block_binding` works only with adaptive thinking:

```
thinking: {"type": "adaptive"}
```

Sending `block_binding` together with `thinking: {"type": "disabled"}` is a 400. Disabled thinking has its own limit too: Claude Haiku 5.5 accepts it only at effort `high` or below.

The developer has to choose. Adaptive thinking makes `drop_block` available. Staying disabled means omitting `block_binding` and keeping the history append-only, or stripping thinking blocks from the edited turn on.